**Checking that personal instructions were picked up**

Grace, a research programmer, added a setup script to her own Anthropic-hosted Claude Code cloud environment so that her preferences would load without being committed to the lab's repository:

```bash
#!/bin/bash
mkdir -p ~/.claude
cat > ~/.claude/CLAUDE.md <<'EOF'
Use conventional commit messages.
EOF
```

She had been judging whether it worked by reading Claude's commit messages and guessing.

The `/context` command gives a direct answer. Grace starts her next cloud session, runs `/context`, and looks under **Memory files**. The entry she needs is `/root/.claude/CLAUDE.md`, which is how the file written to `~/.claude/CLAUDE.md` appears there. Seeing that path confirms that Claude Code loaded the file, which it treats as user instructions for the session.